`Mcp-Name` is the standard header that mirrors `params.name` or `params.uri` under Model Context Protocol (MCP) SEP-2243, created 2026-02-04 for the Streamable HTTP transport. Extra whitespace around its value does not count as a header/body mismatch. Given the header `Mcp-Name:  foo ` and a body containing `"params": {"name": "foo"}`, a server MUST accept the request, trimming the whitespace per the HTTP spec. The proposal has Final status and records the accepted design; the current MCP specification is the authority.